**Separating desktop actions from other content blocks**

Not every block in a Claude API response is a desktop action, particularly when tools such as bash or the text editor are declared alongside computer use. Your desktop handlers should receive only the blocks meant for them, while other tools' calls go through their own routing. Two checks over `response.content` select the right ones in Python:

```python
computer_calls = [
    block
    for block in response.content
    if block.type == "tool_use" and block.toolset_name == "computer"
]
```

The first check finds tool calls. The second relies on `toolset_name`, which is `"computer"` for members of the `computer_toolset_20260801` toolset.